**What analysts scan first, and the tightest table**

Analysts look first at valuation multiples and at what the Street expects, so the Valuation Snapshot and Consensus Estimates sit at the visual center in 8.5pt text. The tightest spacing found in any template goes to a different table: 8pt type (size: 16) and rows 240 DXA high, used for the Financial Summary. Both settings come from the formatting notes for the equity research tear sheet in the S&P Global tear-sheet skill.